A connected knowledge base adds to vendor reviews, process documentation and runbooks. A project tracker adds to change requests, status reports and, through workload data, capacity planning. IT service management (ITSM) tools support change requests and runbooks, procurement tools support vendor reviews, and chat and calendar support status reports. All of these MCP (Model Context Protocol) connectors are optional, because each command and skill also runs standalone on user-provided details. The README's word for the connected mode is "supercharged", and the plugin it describes is Anthropic's Operations plugin in anthropics/knowledge-work-plugins.